**Our style guide bans trailing underscores in names. Can I argue that `system_:` in the `anthropic` gem is a typo, or is it deliberate? And does it want special objects?**

It's deliberate. Ruby already has a method called `Kernel#system`, and the Anthropic Ruby SDK names its system prompt keyword `system_:` to avoid shadowing it. Keep the underscore in your Claude API calls and make a style exception.

As for the value, `system_:` takes an array of text blocks, and those blocks can be ordinary hashes. The SDK's `OrHash` type alias is what permits plain hashes there:

```ruby
client.messages.create(
  model: :"claude-opus-5-6",
  max_tokens: 16000,
  system_: [{ type: "text", text: "You answer questions about our menu." }],
  messages: [{ role: "user", content: "Any vegetarian mains?" }]
)
```